During a reorganization, an Owner at a marketing agency on a Claude Team plan considers pausing everything her staff build and publish in Claude for a week. She assumes people could still reach their own work and that clients' links would still load.

Both assumptions are wrong. Turning off Artifacts in Organization settings > Artifacts, on a Team or Enterprise plan, stops everyone from opening, editing, downloading, or sharing the organization's artifacts in Claude, including the users who made them. Nobody can open an artifact to restart it either. Links already shared stop working, including public links and links for people invited by email.

Nothing is deleted, and the links work again once Artifacts is back on. Legacy artifacts and live artifacts are exceptions that keep working, although links shared by republishing one of them as an artifact stop.